A Console Admin API key starts with `sk-ant-admin01-`, and a Compliance Access Key starts with `sk-ant-api01-`. For calls to the Claude Compliance API that authenticate with a key, these two types are the ones accepted, and either goes in the `x-api-key` request header:

```text
x-api-key: sk-ant-admin01-...
```

When a missing or wrong key causes a 404 whose whole message is `Not found`, the fix is to confirm that this header is present and that its value has one of the two prefixes.